The button is grayed out. A contractor building a ticket-triage tool for an elevator-maintenance company has opened the API keys page in the Claude Console, and **Create key** won't respond. He's tempted to borrow a coworker's credential.

The fix sits with an organization admin. That holds when **Create key** is missing, when it's disabled, and when the Console says you don't have permission. An admin has three remedies:

- changing your role
- changing the key creation settings, which are on the Console's Security page
- creating a service account key for your workload

A service account key is a Developer API key that acts as a service account instead of a person. The triage tool will run unattended after the contract ends, so the contractor asks the admin for that third option. The key won't stop working when he leaves.